**Passing a plain string as system message content**

*I was about to write `"content": "some text"` for a system event in Python. Is a bare string what Managed Agents expects?*

Use a list instead. In Claude Managed Agents (beta), the `content` of a `system.message` event is a list of text items, each with a `type` of `text` and a `text` value. With `client` as your SDK client and `session` an existing session on a model that supports the event:

```python
client.beta.sessions.events.send(
    session.id,
    events=[
        {
            "type": "system.message",
            "content": [
                {
                    "type": "text",
                    "text": "The user's current timezone is America/New_York.",
                },
            ],
        },
    ],
)
```

The list needs at least 1 text item and can carry up to 1,000. In C# and Go the same field is named `Content`.